A team building a travel-planning chatbot on the Claude API found five ways their backend alters old messages, and each one makes Claude Opus 5.5 lose earlier reasoning. They have one sprint and cannot agree on where to begin.

The feature involved is preserved thinking: each `thinking` block's signature records the system prompt, tools and messages before it, so an edit to that history invalidates later blocks. Rank the causes by turns of reasoning lost. The replay probe, which resends saved conversations and records the breaks, produces a per-conversation summary with two values: the pattern diagnosed at the conversation's first break, and `distinct_dropped_blocks`. Group the conversations by first-break pattern, then add up `distinct_dropped_blocks` within each group. The pattern with the largest total gets fixed first, and the team works down the list from there.